**A model mapping that stops the Claude apps gateway from booting**

Boot fails when a model in `gateway.yaml` is mapped to an upstream (inference provider) that isn't configured. The cause is a key under `upstream_model` in the `models` block that matches no upstream's `name`, a value that defaults to the provider name. A deployment with only Anthropic and Amazon Bedrock upstreams therefore leaves out any `foundry` line:

```yaml
models:
  - id: claude-opus-4-8
    label: Claude Opus 4.8
    upstream_model:
      anthropic: claude-opus-4-8
      bedrock: us.anthropic.claude-opus-4-8   # or an inference-profile ARN
```

A Microsoft Foundry upstream would add `foundry: your-opus-deployment-name`. Besides `id` and `label`, the entry accepts optional `description` text for clients that display it.